`NextMessage()` advances a `BetaToolRunner` by one turn at a time. The runner is the Anthropic Go SDK type that handles the loop between Claude and your tools, and this method is there for code that wants more control over it. Each call takes a context and returns a message and an error. A `nil` message means the conversation is complete, so the loop should break.

```go
for {
	message, err := runner.NextMessage(ctx)
	if err != nil {
		log.Fatal(err)
	}
	if message == nil {
		break // Conversation complete
	}
	// Process the message...
}
```